Spending on an insurance broker's industry-outlook generator has outgrown its budget, though nobody complains about the reports. It runs Claude Fable 5.1 at `high` effort, and the developer is considering shorter prompts as a fix.

When costs are too high and quality is fine, the Claude Platform lever to try is lower effort on the same model. Effort is a per-request setting that trades cost for intelligence. Anthropic's November 3, 2026, DeepResearch Bench II runs measured Claude Fable 5.1 on 44 fully graded research tasks:

- `low`: 60.2% at $3.85 USD per task
- `medium`: 62.1% at $4.77 USD
- `high`: 62.5% at $6.10 USD

Going from `low` to `high` gained 2.3 points (95% interval 1.3 to 3.3), and `low` to `medium` gained 1.9 (0.6 to 3.1). Since `medium` captured most of the gain for $1.33 USD less than `high`, it is the first setting to test on the broker's reports.